A model router that switches Claude models inside a single conversation has two side effects on the Claude API. The prompt cache starts over, so the prefix cached so far is no longer reused. For many pairs of models, the thinking produced by the earlier model is also dropped. Changing the effort level, which sets how many tokens the model spends, is the alternative for adjustments within a conversation.